A no-PHI record is what Anthropic retains after a customer confirms that an organization doesn't process protected health information (PHI), for the Enterprise Frontier Safeguards (EFS) beta on Claude Platform. The confirmation is given in the Verification Portal at https://portal.anthropic.com, usually as part of creating or linking an organization there. The record applies to the entire organization, so isolating PHI in its own workspace isn't sufficient, and those workloads belong in an organization that doesn't get EFS. It also prevents the organization from turning on HIPAA readiness.